Before any action that emails a signer or destroys data, Propper, the e-signature plugin in the Claude marketplace, calls for specific confirmation wording. That required wording belongs to a shared vocabulary for agreement work, which also takes in the roles of recipients and the order in which they sign. Within Propper, this vocabulary is provided by the agreement-workflows skill.